An employee at a law office is changing roles, and Bernard, the office's systems manager, needs to see which Zoom apps that person has asked for and then switch one app's subscription off for them.

Two user-level operations in the Zoom Marketplace API fit, according to the Zoom plugin in Anthropic's `knowledge-work-plugins` repository:

```
GET   /marketplace/users/{userId}/apps
PATCH /marketplace/users/{userId}/apps/{appId}/subscription
```

The GET call gets a user's app requests, and its operation ID is `getUserAppRequests`. The PATCH call enables or disables a user's app subscription, and its operation ID is `Enable/Disableuserappsubscription`. It needs both the user's ID and the app's ID in the path, and the same endpoint covers turning the subscription on as well as off. Bernard sends both calls to the base URL `https://api.zoom.us/v2`.